An equity analyst who wants to run a stock screen or generate investment ideas with Claude can find a slash command for that purpose in anthropics/financial-services, Anthropic's GitHub repository of agents, skills and data connectors for financial-services workflows. The command belongs to the equity-research vertical plugin and is called `/screen`. Its definition sits at `plugins/vertical-plugins/equity-research/commands/screen.md`. According to the repository's README, users are responsible for verifying outputs and for compliance with the laws and regulations that apply to their firm.